**I'm about to turn on a connector for our Claude Code users. Does its traffic come from their machines, and do I need new network rules?**

The traffic comes from their machines, so check your rules. On Claude for Government, the standalone Claude Code command-line tool reaches each connector's address from the user's device. This applies to every connector that an administrator applies to **Claude Code** on the **Connectors** card.

If the connector uses OAuth for sign-in, the tool also reaches that connector's sign-in service from the device, so allow both destinations. These addresses are in addition to the Claude for Government gateway address, which the tool reaches over HTTPS on port 443 for sign-in, organization settings, and model inference.